**We print "tokens remaining" into the agent's prompt on every step. Does Claude Fable 5.2 react to that number?**

Yes. When a harness shows Claude Fable 5.2 a token budget for the task and how much is left, the size of that budget influences how much the model spends. Anthropic tested this on coding tasks at `high` and `xhigh` effort: taking a large budget out of the prompt brought cost down, and performance was equivalent. Run your own tasks without the budget text and compare.

Keep the scope in mind. The result concerns budget text written into the prompt. The Claude API's task budgets are a beta feature that Anthropic's testing did not cover, so this finding says nothing about them.